`rightmodel/TAU_BENCH_SETUP.md` is a file in Anthropic's anthropics/cwc-workshops GitHub repository. It is a setup guide for τ-bench, Sierra's open-source benchmark for agentic tool use, written for attendees of the Picking the Right Model workshop at the Code with Claude conference who do not have an evaluation suite (eval) of their own. The guide tells anyone who already has an eval to skip the file entirely and point the workshop's `eval-audit-and-sweep` skill at their own code instead.